In asynchronous programming, a client often wants to save a task's identifier before the server's reply comes back. That is possible when the client knows the identifier from the start, and it also removes the step of digging a server-assigned value out of the first response before status polling. The Model Context Protocol (MCP) proposal SEP-1686 (created 2025-10-20) lists this simplicity among the benefits of client-generated task IDs, where a task ID is the value used to query a task's state and results. The proposal documents experimental tasks from the `2025-11-25` specification and is now a historical record.